**Q: I put a folder in `allowRead`, auto-allow is on, and Claude Code still stopped a sandboxed command that mentions that folder. Bug?**

Probably not. Check whether the same path falls under a `Read` or `Edit` deny rule in your permission settings. In Claude Code's Bash sandboxing, auto-allow approves most sandboxed Bash commands without a prompt, yet Claude Code can still ask about or block some commands that name a path covered by a `Read(path)` or `Edit(path)` deny rule. Listing the path in the sandbox's `allowRead` list doesn't exempt it. This behavior requires Claude Code v2.1.345 or later, and it applies to some such commands, not necessarily every one.